An outside engineer has finished reviewing the tests for a film-festival scheduling assistant built on the Claude API. Her draft report opens with "Broken: the categories are badly unbalanced." The test author later mentions that he weighted the cases that way on purpose.

The eval health checklist draws a line between checking and reporting. Its checks are phrased as direct instructions, but what goes back to the person who owns the eval should be observations and suggestions. An eval's author almost always has context that justifies choices an outsider would flag.

A better line states what was seen and proposes an option: "Most cases are about screening times. If that is unintended, adding venue and ticket questions would even out the set." The author can then explain the choice or accept the suggestion.